**Nightly inventory job: do the oldest EFS buckets come back first?**

*I assumed oldest first, with everything in a single response.*

Neither assumption holds. The Admin API lists an organization's Amazon S3 storage destinations for Enterprise Frontier Safeguards (EFS, in beta) newest first, and it splits the results into pages. A page holds 20 results by default, and `?limit=` raises that to at most 1,000.

```
GET /v1/organizations/external_storage
GET /v1/organizations/external_storage?limit=1000
GET /v1/organizations/external_storage?page=<next_page value>
```

To move forward, take the `next_page` value from the response you just received and send it back as `?page=` on the following request. Since the newest destinations lead the list, your job reaches the oldest ones at the end, after it has walked through the pages.